`ant profile activate` is part of cleaning up after an interactive `org:admin` session with Anthropic's Admin API. Before logging in, run `ant profile list` and note the active profile, marked `*`. When done, unset `ANTHROPIC_AUTH_TOKEN` and activate the noted profile, or a different one if none was marked or the marked one was `admin`. If no other profile exists, log out with `--all`, which removes every profile and credential.

```bash
unset ANTHROPIC_AUTH_TOKEN
ant profile activate <profile>
# with no other profile:
env -u ANTHROPIC_BASE_URL ant auth logout --all
```